A small bakery's owner built a skill for turning supplier emails into order sheets, and it lost to another version in testing. She has time for two or three edits before the weekend and wonders which suggested changes could actually flip the result.

The skill-creator plugin's Post-hoc Analyzer, which reviews a blind comparison and proposes fixes for the losing skill, gives every suggestion one of three priority levels. A **high** suggestion would likely change the outcome of this comparison. A **medium** one would improve quality but may not change the win or loss. A **low** one is nice to have, a marginal improvement.

The level appears in each suggestion's `priority` field:

```json
{
  "priority": "high",
  "category": "tools",
  "suggestion": "Add validate_output.py script similar to winner skill's validation approach",
  "expected_impact": "Would catch formatting errors before final output"
}
```

She starts with the items marked high.